**Tokens, web search or code execution**

A user's spend in the legacy Claude Enterprise per-user cost report can be separated into three components: token charges (`tokens`), web search (`web_search`) and code execution (`code_execution`). A row that merges all components into one combined total carries null instead of a component name. The field on rows from `/v1/organizations/analytics/user_cost_report` that holds this label is `cost_type`, which is also the `group_by[]` value that requests the breakdown.